Anyone checking what the Model Context Protocol (MCP) requires today for Roots, Sampling or Logging should read the current MCP specification and its changelog, not the proposal that deprecated those features. That proposal records the design at the time of acceptance and is not updated for later protocol changes. It is SEP-2577, "Deprecate Roots, Sampling, and Logging", a Standards Track document by Kurtis Van Gent dated 2026-04-14, which now has Final status.